**I figured turning off Auto mode in the Enterprise Admin Console makes Claude Code stricter across the board. Any catch? Our managed settings allow `Bash`.**

With a broad allow rule such as `Bash` in the computer's managed settings, there is one. In Auto mode and in plan mode, Auto mode's check disregards that broad rule and checks each command itself. Turning off **Allow Auto mode**, or setting `permissions.disableAutoMode` in the console JSON, stops that check. The computer's broad allow rule then lets Claude Code run commands without asking the signed-in developer.

To make Claude Code ask again, add an ask rule to your console JSON. Ask rules are applied before allow rules, whichever set of settings they come from.